Since no invoice arrives for it, the developer of a meal-kit company's substitution helper treats her test traffic as invisible to the ceiling on what her organization may spend in a month. She runs those tests on the Claude API credits included with a Claude Team plan and leaves them out of her forecast.

That forecast runs low. Credits from a Claude Max, Ultra, or Team plan don't change how rate limits and spend limits work on Claude Platform, and usage paid with them counts toward the organization's monthly spend cap. Her corrected estimate adds credit-funded tests and purchased usage together, then compares the sum with the cap. To keep the tests from taking too much, she can give them their own workspace in the Claude Console and set a spend limit on that workspace.